day-planner is an example skill that Claude Academy made up to show how skills, folders of written instructions for Claude, are laid out. Typing "Plan my day." makes the AI open `day-planner/SKILL.md` and follow it. The body of that file has a heading, a list of steps and a list of rules:

```markdown
# Day planner

## Steps

- Check my email for anything I need to do.
- Check my calendar for anything I need to do.
- Make one plan for the day, with a time for each thing.

## Keep in mind

- Put anything due today first.
- Say where each thing came from: email or calendar.
- Keep noon to 1:00 free for lunch.
- Don't reply to any email or change my calendar. Only make the plan.
```